**I signed in to Google Cloud again and Claude Code keeps repeating "Google Cloud credentials expired or invalid." How can I check the credentials on their own?**

Take Claude Code out of the picture and run this in the same shell:

```bash
gcloud auth application-default print-access-token
```

That command confirms whether the identity works outside Claude Code, and it is the check to make when the error repeats after a refresh. The error itself means Google Cloud's Agent Platform returned a 401 for expired or rejected credentials.

Skip this check if the hint says credentials are managed by this environment (retry or contact your administrator), or if `CLAUDE_CODE_USE_ANTHROPIC_GOOGLE_CLOUD` is set, where the steps for Claude Models on Google Cloud (Anthropic managed) apply.